A coworking desk-booking app has two helper agents with opposite needs. One should look at code and never change it. The other must edit and run code but has no reason to browse the web. So far the developer has only asked them nicely in their prompts.

Claude Managed Agents (beta) scopes the built-in `agent_toolset_20260401` toolset per agent, in either direction. Allow-list style sets `"enabled": False` in `default_config` and turns on named tools in `configs`; with `read`, `glob` and `grep` that yields a read-only reviewer. Deny-list style sets `"enabled": True` and turns off named tools; removing `web_fetch` and `web_search` suits a test writer. Each value is the `tools` argument of `client.beta.agents.create` in the Python SDK:

```python
# reviewer: allow-list
tools=[{"type": "agent_toolset_20260401",
        "default_config": {"enabled": False, "permission_policy": {"type": "auto"}},
        "configs": [{"name": n, "enabled": True} for n in ("read", "glob", "grep")]}]

# test writer: deny-list
tools=[{"type": "agent_toolset_20260401",
        "default_config": {"enabled": True, "permission_policy": {"type": "auto"}},
        "configs": [{"name": n, "enabled": False} for n in ("web_fetch", "web_search")]}]
```